**Pull request description: splitting the document tool into a writer and a reader**

*Platform:* Claude Models on Google Cloud (Anthropic managed), with access controlled by Google Cloud IAM.

**What changes.** The tool used to run under one identity. It now has two components, each with its own predefined role.

```
writer (roles/claude.user)
  POST   /v1/files                      files.create
  DELETE /v1/files/{file_id}            files.delete
  POST   /v1/messages/batches           messageBatches.create

reader (roles/claude.viewer)
  GET /v1/files/{file_id}               files.get
  GET /v1/files/{file_id}/content       files.get
  GET /v1/messages/batches/{message_batch_id}           messageBatches.get
  GET /v1/messages/batches/{message_batch_id}/results   messageBatches.get
```

**Why the writer has Claude User.** Uploading and deleting files both change what is stored. Among the predefined roles, only `roles/claude.user` and `roles/claude.admin` include `files.create` and `files.delete`, and `roles/claude.viewer` lacks both. Claude User has everything Viewer has plus every other permission on workspace resources (`environments.processWork` is one example), so the writer can also send messages and count tokens later without moving to Admin.

**Why the reader needs no more than Claude Viewer.** One `get` permission per resource authorizes the metadata and the content together. `files.get` opens a file's details and its download, and `messageBatches.get` opens a batch's metadata and its results. All three predefined roles hold both permissions.

**For reviewers.** The reader can't upload or delete files, but it can fetch file content and batch results, not just metadata.

**Deployment step.** Of the two audit log types, Data Access and Admin Activity, the file and message batch routes use Data Access. Turn on Data Access logs before rollout so that calls from both components are recorded.